**A dependency step that comes before the 60-second wait**

Polling a Claude Message Batch from Rust involves a pause, so that the Anthropic Rust SDK's `batches.retrieve` call is spaced out while the batch is still processing. Written for a one-minute interval, the pause looks like this:

```rust
tokio::time::sleep(std::time::Duration::from_secs(60)).await;
```

That line relies on Tokio's `time` feature, so the project needs the feature enabled first. The command that adds it is `cargo add tokio --features time`.